SDK tracing for Managed Agents records the outbound side of your integration. With OpenTelemetry set up, the Anthropic SDK emits a span for each request that your own code sends, and the events you send to a session are one example. These spans are created inside your application, and your OpenTelemetry exporter forwards them to your observability platform. The agent's own work within the session, such as its model requests, is covered by the separate API tracing feature.